Board members of a condominium association paste their 50-page management agreement into a Q&A tool and fire off questions. The developer currently glues the instructions, the agreement and the question into one string, so the whole text is processed anew each time.

Prompt caching on the Claude API suits this case. The layout puts a short instruction in the first `system` text block and the full document in a second block marked with `cache_control`. The document is cached as part of the prefix, and the question in `messages` stays uncached. With the Python SDK:

```python
client = anthropic.Anthropic()

response = client.messages.create(
    model="claude-opus-5-6",
    max_tokens=1024,
    system=[
        {
            "type": "text",
            "text": "You are an AI assistant tasked with analyzing legal documents.",
        },
        {
            "type": "text",
            "text": "Here is the full agreement: [full text]",
            "cache_control": {"type": "ephemeral"},
        },
    ],
    messages=[
        {"role": "user", "content": "What are the key terms and conditions in this agreement?"}
    ],
)
```